An on-call helper for a web hosting company reads logs and restarts services through tools. In a one-off test call, a declined request was picked up by the backup model the developer had listed. After she moved the same settings into the SDK's beta tool runner, that backup sometimes didn't appear to get its turn.

Her requests use server-side fallback, a beta on the Claude Messages API that retries a refused request on the models named in `fallbacks`. On a message thread, the API might skip a fallback model. She never asked for a thread, but the SDK's beta tool runner uses one by default, so the caveat applies to her agent loop.

Code running on a thread shouldn't assume that every listed model is tried. A `fallback_message` entry in `usage.iterations` shows that a fallback model ran, and it answered when `stop_reason` isn't `refusal`.